**Ending access to a custom tool without deleting its definition**

Partway through a Claude Messages API conversation with async tools, an application may need Claude to quit using one of its custom tools. Don't delete the definition. The method depends on the model. Where the beta feature mid-conversation tool changes is missing, any new call gets a `failed` result whose content explains that the tool is no longer available. Where the feature exists, withdraw the tool with a `tool_removal` block.